A developer building a homework-help chat in Python wants the tutor's answer delivered as a stream rather than as one finished object. He has been calling `client.messages.create(**params)` in the Anthropic Python SDK, which returns a `Message`, and he wonders whether he needs a different part of the SDK.

He can stay on the same resource. The streaming method on Messages is `client.messages.stream(*args)`. Its return type differs from that of `create`: it gives back a `MessageStreamManager[MessageStream]` or a `MessageStreamManager[MessageStreamT]`.

```python
def open_stream(client, *args):
    manager = client.messages.stream(*args)
    return manager  # a MessageStreamManager, not a Message
```

In this snippet `client` is the SDK's client object. Any of his helper functions annotated to accept a `Message` need a separate path for the streaming case, because `stream` hands over a stream manager.